`/goal` in Claude Code extends how long Claude keeps iterating by letting the user define what done looks like. Each time Claude tries to stop, an evaluator model checks the user's condition and sends Claude back to work until the goal is met or the user-defined number of turns is reached. Claude therefore doesn't have to decide what is "good enough" and end the loop early. The Claude Code team says this is why deterministic criteria, like number of tests passed or a score threshold, are so effective.

```
/goal get the homepage Lighthouse score to 90 or above, stop after 5 tries.
```